A platform engineer named Tobias has two requests on his desk. The operations team wants every sales call saved automatically, the same way each time. The sales managers want to ask an AI assistant what was said in last week's calls. He is unsure whether one approach should serve both.

The Recording & Transcription guide in the Zoom plugin, a partner-built Claude plugin in Anthropic's knowledge-work-plugins repository, splits these cases. For deterministic archival pipelines, it recommends keeping the REST API plus webhooks as the primary route. For AI-agent retrieval of summaries and transcripts through tool discovery, it recommends `zoom-mcp`, the plugin's skill for AI-driven transcript and summary retrieval. Following that advice, Tobias builds the automatic saving on webhooks and REST calls, and points the managers' assistant toward `zoom-mcp`.